A hospital's director of quality has a backlog of patient charts that trained staff must read and convert into standardized registry submissions. He wonders whether any software reads a chart with judgment, since matching keywords has not been enough. Carta Healthcare built Lighthouse for this job. Lighthouse is the company's platform for clinical data abstraction, the term for turning patient records into registry-ready data, and the specialists who do this work by hand are called abstractors. According to Anthropic's April 8, 2026 article on Carta Healthcare, Lighthouse uses Claude to reason across clinical documentation the way a trained abstractor would. That approach fits the director's backlog because human abstractors interpret physician notes, reconcile conflicting documentation and apply clinical judgment where the record isn't clear, and the article says traditional automation tools haven't been able to close that gap.